A newly hired security lead is listing what to run once code is live, and which of those activities AI really changes. Anthropic's list appears in Deputy CISO Jason Clinton's July 21, 2026 article "How Anthropic secures its AI-native software development lifecycle," which assumes that increasingly sophisticated attackers will quickly identify any vulnerability. The standard-practice programs are a public bug bounty program, red team simulated attacks, and regular vulnerability scans across dependencies, secrets, supply chain, cloud posture and containers. Claude plays a large role in these.

Clinton named two larger changes to monitoring that result from Anthropic's AI-native lifecycle. One is alert triage, where Claude starts reviewing production logs when an alert fires. The other is code migrations, the changes needed to fix a systemic flaw in how a company operates.